**Q: Text trickles in, tool input trickles in, so web search results from Claude trickle in one page at a time too, right?**

Not in Anthropic's example of a streamed web search on Claude Opus 5.6. The results block, of type `web_search_tool_result`, delivers its data up front. Its `content_block_start` event holds a `content` array with the search results, and the very next event is `content_block_stop`. No `content_block_delta` events appear for that block.

In that Messages API stream the block sits at index 2, so the whole sequence for it is two events: a start with index 2 and a stop with index 2. To list the pages Claude found, check the block type on each `content_block_start` event, and when it is `web_search_tool_result`, read `content_block.content` right there.